Every Monday, Claude's instructions in a bike-share operator's repairs channel snap back to older wording. A fleet manager rewrites them by hand during the week, and a scheduled job applies the company's Terraform configuration over the weekend. The developer has been posting reminders asking people not to touch the settings.

The snap-back is expected. When Anthropic's Terraform provider manages Claude Tag (Claude in Slack) through the Claude Tag API (beta, Claude Enterprise organizations only), it reverts manual edits: the next `terraform apply` undoes most changes made outside Terraform.

To make the manager's wording last, put it in `instructions` inside the `settings` of the `anthropic_beta_claude_tag_slack_channel` resource and apply it. In place of reminders, use Claude Tag read-only mode, which stops most manual edits before they happen. Both behaviors cover most edits rather than all of them.